**Tunneling a local Zoom webhook server without ngrok**

Someone testing Zoom webhooks locally who is not using ngrok, the recommended choice, has two other tools in the testing guide of the Zoom plugin for Claude. One takes just the port of the local server:

```bash
npm install -g localtunnel
lt --port 3000
```

The other takes the server's full base URL, such as `http://YOUR_DEV_HOST:3000`, passed to `cloudflared tunnel --url` after running `brew install cloudflare/cloudflare/cloudflared`. The first tool is localtunnel, and the second is Cloudflare Tunnel.